**Q: I've worked in equity research for years, and Kepler's Claude plugin looks aimed at professional analysts like me. Is that the intended audience?**

It is. The Claude marketplace listing says Kepler is built for financial analysts, and it names three examples: buy-side analysts, equity researchers and asset managers. Equity researchers are explicitly on that list. The listing also describes the kind of work it has in mind, saying the plugin is for all workflows where "probably right" isn't good enough. That phrase is the listing's own wording. It sits alongside the listing's claim that every number Kepler returns is traced to a source document, page and line item, with answers drawn from SEC filings, earnings transcripts and market data.